A user who wants Claude to put a new document in OneDrive, or to revise one that is already stored in SharePoint, needs more than search access. Creating and updating files in those two services is a write action, possible only when write tools are enabled for the organization. The component that supplies these tools is the Microsoft 365 connector for Claude, on Team and Enterprise accounts.